By default, Claude Code keeps auto memory in a separate folder for each project: `~/.claude/projects/<project>/memory/`. To have that memory stored in a folder you pick, such as `my-memory-dir` in your home directory, add this to a settings file:

```json
{ "autoMemoryDirectory": "~/my-memory-dir" }
```

The key doing the work is `autoMemoryDirectory`. It accepts two path forms, an absolute path or one prefixed with `~/`. Project and local settings files can set it only under the workspace trust rule that governs hooks.